To avoid fetching too early, a developer at a chain of fitness clubs hard-coded a long sleep into the script that collects yesterday's Claude skill usage. Some days the script still fails, and each time he lengthens the wait.

No fixed wait is reliable, because freshness on the engagement and adoption endpoints of the Claude Enterprise Analytics API varies by query and slips when an upstream pipeline is late. The API supplies a better signal. Asking for a date that is not yet available returns a 400 error that names the most recent available day. The script should read that error, fetch up to the named day, and try the missing date again later. If data is still absent well past the typical 1-day lag, the usual cause is a data pipeline failure on Anthropic's side, and he should contact support if the gap persists.